The device policy for the Claude desktop app is set through an organization's device management (MDM) tool and is one of the controls that apply to the new unified Claude experience on Enterprise plans. On managed computers, it limits which folders can be connected and disables local MCP servers and extensions that users add. It can also require sign-in to the organization and can turn off computer use, the capability that lets Claude use a member's computer.